**Moving from the Claude API to Microsoft Foundry next quarter, possibly Bedrock too. Do prefix checks on thinking blocks follow us there?**

Plan for them on both. The prefix check, which compares a returned thinking block's preceding `system`, `tools`, and messages on models with preserved thinking such as Claude Sonnet 5.6, is listed as stable on these platforms:

- Claude API
- Amazon Bedrock
- Amazon Bedrock (bedrock-runtime)
- Claude Platform on AWS
- Claude Models on Google Cloud (Anthropic managed)
- Claude Models on Google Cloud (Google managed)
- Microsoft Foundry

Bedrock has a date condition for Claude Fable 5.1, Claude Opus 5.5, Claude Sonnet 5.5, and Claude Haiku 5.5. On those models, the 400 error applies to AWS accounts that first used Claude on Bedrock on or after August 31, 2026.